A log-analysis assistant on the Claude API runs a nightly job that masks API keys in stored conversations. Each morning, resumed chats carry a history that differs from what Claude saw the day before.

The timing of the masking matters for preserved thinking. When a `thinking` block is replayed, the API checks that the conversation before it is unchanged, and rewriting an already-sent turn is an edit to that history. A harness (the code that builds each request) that redacts sent turns routinely should redact before the first send. The masked text is then what Claude sees first and what later requests repeat.

Keys that were already sent must still come out. Remove them from every message and summary, then delete every `thinking` and `redacted_thinking` block after the first place each appeared, or all such blocks if the key was in `system` or `tools`.